**Linked billing's entry condition for a customer organization**

Linked billing (beta), the Claude Platform OAuth feature that bills an app's Claude API requests to the customer, has one eligibility condition for the customer's Claude organization: it pays Anthropic directly for API usage, either with prepaid credits or by invoiced billing. A Claude subscription alone doesn't satisfy this. An organization that has only a subscription, with no Claude API access of its own, is stopped at the first step, because it can't link your app.